**Code review: handling a Claude API response in Rust**

A pull request using the beta `anthropic` Rust SDK contained this handler, where `message` is the result of `client.messages().create(params).await?` on a request with extended thinking enabled:

```rust
for block in &message.content {
    match block {
        ContentBlock::Thinking(block) => println!("Thinking: {}", block.thinking),
        ContentBlock::Text(block) => println!("Response: {}", block.text),
    }
}
```

**What is right.** The two arms read the correct fields. Reasoning arrives as `ContentBlock::Thinking` and is read from `block.thinking`, while the answer arrives as `ContentBlock::Text` and is read from `block.text`.

**Change 1: add a wildcard arm.** A match on `ContentBlock` always needs a catch-all like `_ => {}`. The API can add variants, so listing the known ones is never sufficient.

**Change 2: check why the reply ended.** The handler prints content without looking at `message.stop_reason`, which is an `Option` holding a `StopReason`. Two values need their own treatment. `Some(StopReason::Refusal)` signals that the model refused, and `message.stop_details` carries the details. `Some(StopReason::MaxTokens)` signals a truncated reply, for which the remedy is a higher `max_tokens`.

Revised version:

```rust
use anthropic::types::messages::{ContentBlock, StopReason};

match message.stop_reason {
    Some(StopReason::Refusal) => eprintln!("Refused: {:?}", message.stop_details),
    Some(StopReason::MaxTokens) => eprintln!("Cut off: raise max_tokens"),
    _ => {
        for block in &message.content {
            match block {
                ContentBlock::Thinking(block) => println!("Thinking: {}", block.thinking),
                ContentBlock::Text(block) => println!("Response: {}", block.text),
                _ => {}
            }
        }
    }
}
```

Both `ContentBlock` and `StopReason` are imported from `anthropic::types::messages`.